A developer who planned to have Claude authenticate to a remote MCP server machine to machine needs a different design, since Claude's OAuth client has no support for the `client_credentials` grant. What Claude offers in its place is a consent-gated option: OAuth 2.0 with client credentials that Anthropic holds. It goes by the name Anthropic-held client credentials, and its type identifier is `oauth_anthropic_creds`.